A manufacturer is building an inspection assistant that answers questions about detailed circuit board photos and short assembly-line videos. The team already operates containers for other services and wants the most it can get from the model on this visual material.

Claude Fable 5.1 does its best work on complex visual inputs when it can analyze, crop, and visually verify in repeated steps. To get the full benefit, the team runs Claude Fable 5.1 as an agent with access to a container, and prepares that container with two things:

* The raw images or videos, here the board photos and line footage.
* Basic image-processing libraries, such as PIL and OpenCV.

With the files and libraries in place, the model can crop to one area of a board, examine it, and check its reading before answering. Where a container is too much overhead, an image-cropping tool alone also helps.